**Q: What comes with Legal Builder Hub?**

The Claude marketplace listing for the Legal Builder Hub plugin shows these components under "What's included":

- `auto-updater` checks installed community skills for updates.
- `cold-start-interview` recommends and installs a starter pack.
- `customize` changes one part of your profile.
- `disable` quiets a skill without removing its files.
- `registry-browser` searches the registries you watch.
- `related-skills-surfacer` suggests skills based on recent activity in other plugins.
- `registry-sync` periodically checks watched registries for new and updated skills.

All seven support the plugin's purpose, which is to find, evaluate, and install community legal skills.